**Finding when a session was last used**

Mei, a team lead at a games studio, wants a "last used" date for long-lived Cowork sessions. She has heard that older calls age out over time and worries that this date will drift as well.

The field she needs is `updated_at` on a Claude Compliance API local session, returned by `GET /v1/compliance/apps/sessions/local`. It is the RFC 3339 UTC timestamp of the session's last retained inference call, and it is always at or after `created_at`, the time of the first retained call.

When a session spans the retention boundary of its child organization, calls older than the boundary are no longer reflected. Retention removes only the oldest calls, so `created_at` is affected while `updated_at` is not, until the entire session has aged out. One caveat applies: on the list endpoint `updated_at` is a lower bound and can momentarily lag for a session that is still active.